**Q: What does `/validate-data` do, and where does it come from?**

A: It is a skill in the Data Analyst plugin, which Anthropic publishes in the anthropics/knowledge-work-plugins GitHub repository. The skill is named validate-data, and you invoke it with the analysis that you want checked:

```
/validate-data <analysis to review>
```

Its purpose is quality assurance before an analysis reaches stakeholders. The skill reviews the work for accuracy, for methodology and for potential biases, and then produces two things: a confidence assessment and suggestions for improvement. The Data Analyst plugin is primarily designed for Cowork, Anthropic's agentic desktop application, though it also works in Claude Code.